HTTP 404 from the IP allowlist endpoints of the Claude Admin API (beta) has five possible causes: the header `anthropic-beta: admin-ip-allowlist-2026-10-22` is absent, the access token has no `org:admin` scope, the credential doesn't match the organization type, the account is an individual Claude Console account, or the organization can't use these endpoints. Resend with the header and a suitable credential, and contact Anthropic support if the error persists. An organization that a cloud platform manages gets 403 or 404, because the endpoints aren't available there.